A JavaScript contractor needs a loop that waits for a user to approve Zoom access on a browserless device. The zoom-oauth skill in the partner-built Zoom plugin (anthropics/knowledge-work-plugins) includes one for Zoom's device flow, `pollForToken(deviceCode, interval)`:

```javascript
async function pollForToken(deviceCode, interval) {
  while (true) {
    await sleep(interval * 1000);
    
    try {
      const response = await axios.post(
        `https://zoom.us/oauth/token?grant_type=urn:ietf:params:oauth:grant-type:device_code&device_code=${deviceCode}`,
        null,
        { headers: { 'Authorization': `Basic ${credentials}` } }
      );
      return response.data; // Success - got tokens
    } catch (error) {
      const err = error.response?.data?.error;
      if (err === 'authorization_pending') continue;
      if (err === 'slow_down') { interval += 5; continue; }
      throw error; // expired_token or access_denied
    }
  }
}
```

Each pass sleeps `interval * 1000` milliseconds, then posts to the token endpoint with axios. On failure it reads `error.response?.data?.error`. It continues on `authorization_pending` and adds 5 to the interval on `slow_down`. Any other error, such as `expired_token` or `access_denied`, is thrown to the caller.